**Let Claude try**, **Go to the page**, and **Dismiss** are the options Claude Desktop presents when the built-in browser meets a CAPTCHA or other human check, which Claude is designed to ask about before attempting. **Let Claude try** gives permission, though it isn't offered on every site or task and needs an owner's approval on Team and Enterprise plans. **Go to the page** lets the user complete the check and then tell Claude it's done. **Dismiss** has Claude leave the check alone. The user is responsible for following each site's terms, including any limits on automated access.